**Q: Zoom plugin's React chat example: message type and state?**

The `Chat` component for the Zoom Video SDK for Web, found in the partner-built Zoom plugin of anthropics/knowledge-work-plugins, describes each message with a five-field `ChatMessage` interface. It keeps five pieces of state: the messages, the input value, the chat privilege (what the user is allowed to send), the receivers, and the selected receiver. The privilege starts as `ChatPrivilege.All`, and the selected receiver is a `number | null` that starts as null.

```typescript
interface ChatMessage {
  id: string;
  message: string;
  sender: { userId: number; name: string };
  timestamp: number;
  isPrivate: boolean;
}

const [messages, setMessages] = useState<ChatMessage[]>([]);
const [inputValue, setInputValue] = useState('');
const [privilege, setPrivilege] = useState<ChatPrivilege>(ChatPrivilege.All);
const [receivers, setReceivers] = useState<any[]>([]);
const [selectedReceiver, setSelectedReceiver] = useState<number | null>(null);
```